**Laying the Foundation for AI in Retail**

Anthropic's Enterprise AI Transformation Guide for Retail opens with a step called "Lay the foundation." Its premise is that driving enterprise-wide AI transformation starts with proactive organizational groundwork. That groundwork has two parts: aligning stakeholders across merchandising, marketing, operations and technology teams, and building governance frameworks for customer data privacy and brand standards.

The guide asks leaders to understand both sides of the ledger. Among opportunities, it names significant productivity gains, inventory efficiency improvements that reduce markdowns, personalized customer experiences that increase conversion and lifetime value, and operational efficiency across customer service and content creation. Among challenges, it names the complexity of integrating technology across fragmented systems, customer privacy considerations, maintaining brand voice and quality standards, and building AI capabilities in organizations without deep technical expertise.

Stakeholder alignment, in the guide's usage, means securing support from nine groups. Executive leadership (the CEO, CFO and COO) controls resources and sets strategic priorities. Merchandising and product leaders understand customer preferences, inventory dynamics and margin targets. Marketing leaders drive customer acquisition, engagement and loyalty, while store operations leaders manage frontline teams and the physical retail experience. Technology leadership (the CIO, CTO and Chief Digital Officer) manages tech stack integration and digital capabilities. Supply chain and logistics leaders manage inventory flow and fulfillment, customer service leaders handle inquiries across all channels, and department heads in key pilot areas can champion adoption within their teams. The last group is frontline staff: store associates, customer service representatives, category managers and digital marketers. According to the guide, they will ultimately determine whether AI tools succeed or fail.

Anthropic's guide closes this list by stating that technical solutions alone cannot drive transformation, and that people, processes and workflows must evolve alongside the technology.